**How to Start Using the Claude Android App**

These steps follow what Anthropic described when it introduced the Claude Android app on July 16, 2024.

**Step 1: Download the app.** The Claude Android app is distributed on Google Play, and downloading it there is how a user gets started.

**Step 2: Use whichever plan you have.** Anthropic's announcement says the app is free and accessible with all plans. Pro and Team are both included, so subscribers on either plan can use the Android app.

**Step 3: Give Claude an image.** The app has vision capabilities, which is Anthropic's name for its real-time image analysis. There are two ways to supply the material:

- Take a new picture.
- Upload a file.

**Step 4: Work across languages.** The feature Anthropic calls multilingual processing provides real-time language translation. Anthropic describes two purposes for it: helping you communicate, and translating aspects of the world around you.

Steps 3 and 4 cover two of the capabilities that the Android app shares with Claude on iOS and the web. Vision handles pictures and uploaded files, multilingual processing handles language, and Anthropic described both as working in real time.